Descrybe and Free Law Project are two of the public service MCP connectors, or links from Claude to outside systems, in Anthropic's legal industry release. Descrybe gives Claude legal-research tools for primary law: it can search cases by concept or citation, check treatment status, find citing authorities, and verify quoted language. Free Law Project connects Claude to CourtListener's millions of US court opinions, PACER dockets, judge profiles, oral arguments, and citation data.